Four chores fill the day of an IT administrator at a regional logistics firm. He runs the company's prebuilt automations, looks after the links between its business applications, checks how well the automated processes are performing, and reshapes data so that one system can use what another produces. He wants to know whether a single Claude plugin covers all four.

The Workato plugin's listing in the Claude marketplace names each of them. According to that listing, users can execute enterprise automation recipes, the listing's term for the automations that get run. They can also manage integrations between business applications, monitor workflow performance, and create complex data transformations. The listing says that all of this happens through Workato's enterprise automation platform. The administrator can find the plugin at claude.com/marketplace/plugins/workato, where an "Add to Claude" link is offered.